**Free training for developers new to Claude Code**

An administrator onboarding developers to Claude Code can point them to training that costs nothing and that each person completes at their own pace. The training is hosted on Claude Academy, which is found at academy.claude.com. The two courses to share are named Claude Code in Action and Claude Code 101.